Among the plugins in the Claude marketplace that carry the "Anthropic verified" mark is one built for competitive research. That plugin is named Klue, and it was made by Klue itself. Anyone browsing the marketplace on claude.com finds it listed under the plugins section with both the verification label and the maker's name shown.